**A trial run before involving real customers**

With only one Claude organization, a developer can't tell whether a request was charged to the customer's side or to their own. The fix is to bring in another organization that the developer also owns and link that one first. It has to pay Anthropic directly, either by invoice or with credit that's able to cover these requests. In Linked billing, the beta feature that charges Claude API requests to an approving customer's organization, this stand-in is called the test customer.